`DirectoryAdded` is a Claude Code hook, a trigger tied to a specific event in a session, that version 2.1.219 added on July 24, 2026. It fired after a new working directory was registered in the middle of a session. Two actions caused that registration: the `/add-dir` command and the SDK's `register_repo_root` control request.